**Shell commands that still wait for approval**

Leo, a data engineer, has already confined his agent's shell commands, yet they aren't being approved on their own. He started writing a handler that waves each one through, which feels redundant for commands that run inside the confinement.

The TypeScript Agent SDK has a field for this. In `SandboxSettings`, the object passed as the `sandbox` option of `query()`, `autoAllowBashIfSandboxed` auto-approves Bash commands when the sandbox is enabled. It defaults to `false`, so Leo has to opt in:

```typescript
options: {
  sandbox: { enabled: true, autoAllowBashIfSandboxed: true }
}
```

The `false` default requires Agent SDK v0.3.324 or later. If Leo's project may be installed with an earlier SDK release, he can't rely on that default and should write the value he wants explicitly.